The Android Join/Start Pattern, an example in the Meeting SDK skill of the partner-built Zoom plugin in Anthropic's knowledge-work-plugins repository, ends with a guardrail about threading. It states: "Treat SDK callback thread behavior as asynchronous; avoid UI blocking." The pattern's attendee flow involves two kinds of SDK callbacks, the init callback and the meeting status callbacks.